**The `examples/` folder of the webapp-testing skill**

The `examples/` folder in Anthropic's webapp-testing skill holds three reference scripts that show common patterns for testing local web applications with Playwright:

- `element_discovery.py` covers discovering buttons, links and inputs on a page.
- `static_html_automation.py` covers using file:// URLs for local HTML.
- `console_logging.py` covers capturing console logs during automation.

The skill lists them as its reference files.